A technical writer has collected many skills in Claude Code. One she never wants to see, one she wants to trigger only by typing it herself, and one has a long description she would like trimmed away. She tried a setting for this earlier and saw no effect.

Claude Code 2.1.129 made the `skillOverrides` setting work. It has three values, and they map onto her three cases. The value `off` hides a skill from both the model and the `/` menu, which fits the skill she never wants. The value `user-invocable-only` hides a skill from the model only, which fits the one she will type herself. The value `name-only` collapses the skill's description, which fits the wordy one. She updates to 2.1.129 or later and assigns one value to each skill.